A furniture retailer runs a shopping assistant whose chats stay open for days while customers measure their rooms. The team is moving it to Claude Opus 5.6 and has rewritten the standing instructions and two tool definitions. Their first idea is to deploy the edits to every open chat at once.

For a Messages API migration to Claude Opus 5.6, changes to `system` or `tools` belong in new conversations. The `system` field holds the system prompt, and `tools` holds the tool definitions. Ruby spells the first `system_`, while C# and Go use `System` and `Tools`.

Changing either field in a running conversation is possible, but the application might need to drop the failing blocks to make it work. The retailer therefore gives the revised prompt and tools to chats that start after the release, and leaves both fields as they were in chats already under way.